Claude Models on Google Cloud (Anthropic managed) and Claude Models on Google Cloud (Google managed) are Google Cloud's two Claude offerings, and the operator sets them apart. The Anthropic managed one is Anthropic-operated, makes Claude Managed Agents available, and supports Messages and Token Counting requests of up to 32 MB. The Google managed one is partner-operated and limits requests to 30 MB. Current size values are in each platform's documentation.